**`read_only` as a guard before writing to a Claude Tag domain entry**

`read_only` marks a Claude Tag domain entry that has some setting the Claude Tag API can't set, such as a condition or an approval requirement. With the value `true`, reading the entry works as usual. Updating it or deleting it doesn't: either request returns `400` with the error code `domain_read_only`. Code can test the flag on each entry before it attempts a write. The API is a beta offered to Claude Enterprise organizations only.